Choosing between Claude Platform on AWS, the Claude API and Claude Models on Google Cloud (Anthropic managed) makes no difference to the release status of cron-scheduled agent runs: Managed Agents scheduled deployments are in beta on all three. The beta header associated with the feature is `managed-agents-2026-04-01`.